# Linking from the customer's chair

Priya manages operations at a company that uses a scheduling product. The product offers Linked billing, a beta feature of Claude Platform OAuth through which its Claude API requests can be billed to her company's Claude organization. Her path shows what the product's operator should tell customers before they link.

She opens the settings screen and reads that approval needs a person with the Admin or Billing role in the Claude organization. She has the Billing role, so she continues. A colleague with neither role would know at this point to hand the task to someone else.

A second line explains the charges: the operator bills her organization only for the Claude usage that her company and its users cause inside the scheduling product.

Beside the button, the product prints the account being linked, "Harbor Logistics, main account." Priya also has a sandbox account in the product, and the label confirms that she's signed in to the right one. The text under the button asks her to check a second account, the Claude account that the approval page will display. She clicks through, reads the Claude account shown there, and approves.

Her browser returns to the product, whose back end exchanges the authorization code. The confirmation reads "Your Claude organization is linked." It makes no claim that billing is active, and the wording is deliberate. A successful exchange establishes the connection, but an organization can link before Anthropic is able to bill it, for instance when it hasn't set up billing yet. If Priya's organization were in that state, a request billed to it could be refused with `user_profile_not_billable` despite the link.